**Finding an earlier prompt, from any project or only this one**

Looking for a prompt typed in a different project needs no extra step in Claude Code 2.1.129, released May 6, 2026, because that version restored the pre-2.1.124 default of searching every prompt across every project. The search lives in the history picker on Ctrl+R. When results from only the current project or session are wanted, the key to press is Ctrl+S.